**Our work happens on `develop`, and our build scripts expect the code at `/workspace/app`. How do I set both when mounting the GitHub repo in Claude Managed Agents?**

Two optional fields on the `github_repository` resource handle this independently. `checkout` decides what is checked out, and `mount_path` decides the directory the repository is cloned into.

```ts
{
  type: 'github_repository',
  url: 'https://github.com/owner/repo',
  authorization_token: process.env.GITHUB_TOKEN,
  checkout: { type: 'branch', name: 'develop' },
  mount_path: '/workspace/app',
}
```

This TypeScript entry goes in the `resources` array of `client.beta.sessions.create`. `checkout` is an object with two forms: `{type: "branch", name: "main"}` selects a branch by name, and `{type: "commit", sha: "..."}` selects one specific commit. Left out, `checkout` falls back to the default branch and `mount_path` to `/workspace/<repo-name>`.